**`workflowSizeGuideline` versus the `/config` choice**

`workflowSizeGuideline` sets the agent count Claude aims for in Claude Code's dynamic workflows, and it can go in any settings file: user, project, local, or managed. A value in one of those files takes precedence over the **Dynamic workflow size** choice in `/config`, which Claude Code stores in `~/.claude.json`. While a settings file sets the key, Claude Code hides that row from `/config`.

```json
{
  "workflowSizeGuideline": "medium"
}
```